**Why stored connection IDs matter after a failed revocation**

Remnants such as OAuth tokens can outlast a profile-wide revocation in Claude Platform OAuth (beta). This occurs when a `user_profile_id` request fails with `503` (unfinished) and the retry comes more than a day later. The late retry closes connections that are still active but skips the leftovers of those the first request ended. Clearing them takes a revocation call for every `connection_id` you stored, a parameter whose retry after `503` has no time limit.